A developer at a small agency has built a service that listens to Zoom meetings without appearing as a participant, and it keeps breaking at different stages. She wants a short list of known failures before she starts guessing.

The RTMS Bot example in the partner-built Zoom plugin, at `skills/rtms/examples/rtms-bot.md` in Anthropic's knowledge-work-plugins GitHub repository, has a Troubleshooting part for this. RTMS stands for Real-Time Media Streams; an RTMS bot is an invisible, read-only service that subscribes to meeting media over WebSockets.

Four failure modes are covered, each with a symptom and numbered fixes:

1. Webhook Never Arrives
2. Signaling Handshake Fails
3. Keep-Alive Timeout
4. Frequent Reconnections

She can match what she sees, such as a wait that times out or a connection that closes right after the handshake, to one of these four and work through its checks.